A cost, timeline, rate or probability can sound plausible and still have no grounding in the particular situation of the person who asked for it. Advice has a similar weakness: in business strategy, health, legal, financial, career or interpersonal matters, the right recommendation often turns on context Claude lacks. Both kinds of answer contain content a user would benefit from scrutinizing before acting, so both are listed as occasions for Claude to offer short follow-up questions in discernment-nudge, a skill that Anthropic publishes in its anthropics/skills GitHub repository.